# The database backup in a self-hosted Claude Managed Agents upgrade

Moving a self-hosted Claude Managed Agents deployment to release 0.20.0 from an earlier release runs a migration, which is a change to the database schema. The change can't be undone. A rollback may therefore depend on restoring a database backup, and a restore discards everything written after the backup was taken. The server is also unavailable while releases are switched, so the work belongs in a maintenance window.

## Tools on the upgrade machine

The machine that runs the upgrade needs the new release's `.tar.gz` archive. It also needs the `age` encryption tool at version 1.4.0 or later, because the backup commands use it.

Kubernetes deployments add a third requirement, `pg_dump`. Its major version must equal the database server's major version, which is 16 or later. With a mismatch, a restore can fail. A server on major version 16 calls for `pg_dump` 16, even if a newer client is available.

Test the connection from `pg_dump` to the database before the upgrade. In a default Kubernetes install, the database password is stored in the Secret named `cma-server-db`.

## What else a rollback uses

Keep three things from the old release alongside the backup: its archive, its images and its settings.

## The exception for patch releases

A patch release is one where only the third number of the release changes. It has no migration, so the backup can be skipped, and so can the release-specific "From" changes in Anthropic's upgrade guide. On Kubernetes, the servers can stay running during a patch upgrade.